**Which `#[Constrained]` option marks a field as required or optional in a Claude PHP SDK structured outputs model? I can't find one.**

The property's type decides this. When the Claude PHP SDK infers the JSON Schema from your model class, a nullable `?type` property becomes an optional field, and every non-nullable property becomes a required field.

```php
use Anthropic\Lib\Concerns\StructuredOutputModelTrait;
use Anthropic\Lib\Contracts\StructuredOutputModel;

class JobPosting implements StructuredOutputModel
{
    use StructuredOutputModelTrait;

    public string $role;
    public ?int $salary;
}
```

`$role` is required because `string` can't be null, while the question mark in `?int` makes `$salary` optional. To flip a field from one to the other, add or remove the `?`. The `#[Constrained]` attribute serves other purposes, such as adding a `description` or `format`, or declaring an array's `itemClass`.